First list every project, then zoom in on a few: that two-step pattern works for Claude Platform usage and cost reports. A request to the Usage and Cost Analytics API (beta header `analytics-usage-cost-2026-08-24`) that returns a row per project supplies the IDs, and a second request names the ones to keep. When a chosen project is an upgraded project, every one of its IDs gets its own entry. The first request uses the first line below, and the second adds the filter:

```
group_by[]=claude_project_id
claude_project_ids[]=claude_proj_...
```